"It changed that word in forty places when I meant one," says Devraj, a technical writer whose docs live in Git. He has been running diffs by hand after every Claude Code turn to spot sweeping replacements.

He can look at each change ahead of time with a `PreToolUse` hook, a handler that Claude Code runs before a tool call. The `Edit` tool replaces a string in an existing file, and its `tool_input` has four fields. `file_path` is the absolute path, `old_string` is the text to find and replace, and `new_string` is the replacement. The boolean `replace_all` says whether every occurrence gets replaced, so that is the field his script should check.

```json
{
  "hook_event_name": "PreToolUse",
  "tool_name": "Edit",
  "tool_input": {
    "file_path": "/path/to/file.txt",
    "old_string": "original text",
    "new_string": "replacement text",
    "replace_all": false
  }
}
```